Anthropic's article "How Claude Code works in large codebases" pairs each Claude Code component with the confusion Anthropic sees most often.

- CLAUDE.md: using it for reusable expertise that belongs in a skill.
- Hooks: using prompts for things that should run automatically.
- Skills: loading everything into CLAUDE.md instead.
- Plugins: letting good setups stay tribal.
- Language server protocol (LSP): assuming that it's automatic.
- MCP servers: building MCP connections before the basics are working.
- Subagents: running exploration and editing in the same session.